An audit is two days away, and a quality systems coordinator has an open 8D problem report whose corrective action hasn't been proven yet. He is tempted to have some reasonable wording put into the verification step so that the document looks complete.

The reference for the root-cause-capa skill in the Claude for Manufacturing plugin warns against this. D6 (Implement and verify) needs proof that the action worked. The reference says that an 8D with a drafted D6 is "a false record of verification", and that in an audit it is much worse than an incomplete 8D. The skill accordingly tells Claude to keep D6 as a structured placeholder with its fields laid out and nothing pre-filled. By the reference's reasoning, the coordinator is better off showing the auditor the empty D6.